A head of product wonders whether people outside engineering could ever contribute real code, and whether it would show in the numbers. It did at Rocket Money while the team built Rowan, its financial agent on Claude. Monthly code commits rose from 11 in December 2025 to 128 in July 2026, an 11x increase in seven months. Much of that growth came from widening who writes code. Rowan's product manager made her first commit on March 24. Within three months she ranked ninth out of 76 PR (pull request) authors, and that ranking covered the entire Rocket Money repository.